Whether an application calls the Claude API or Claude Models on Google Cloud (Anthropic managed), the option to have a refused request retried on a different model within the same call carries beta status. These are the two supported platforms for the feature, whose name is server-side fallback. The beta header that goes with it is `server-side-fallback-2026-07-01`.